No upload step is involved when a developer adds a custom Skill for use in Claude Code; placing its directory on disk is enough. For personal use the path is `~/.claude/skills/`, and for a project it is `.claude/skills/`. To pass the Skill to others there is also the option of Claude Code plugins. None of this makes it appear on claude.ai or the Claude API, and Skills uploaded to those surfaces do not show up locally either, because Claude Code's Agent Skills are filesystem-based and independent of both.